**90.9% on BigLaw Bench**

A score of 90.9% on BigLaw Bench, Harvey's own benchmark, was the highest that any Claude model had reached, according to Harvey, and the model that reached it was Claude Opus 4.7. In the same remarks Harvey pointed to the route by which its legal intelligence comes directly into Claude: a connector named the Harvey for Claude Connector.